**Watching an agent after leaving the OpenAI tracing dashboard**

A team that monitors its systems in Grafana, Datadog or Honeycomb can wire a ported agent into those same tools. The OpenAI Agents SDK supplies a tracing dashboard of its own, while the Claude Agent SDK connects to the existing stack. What makes the connection is the Claude Agent SDK's native support for OpenTelemetry, abbreviated OTel, and its OTel export.